Hassan, the Primary Owner of an engineering consultancy's Claude Enterprise organization, heard that automatic directory updates leave his account untouched. He concluded that he could also skip the company login page, and he was surprised to be required to use it.

Two separate mechanisms are involved. SCIM directory sync, available on Enterprise plans, adds and removes members to match the Identity Provider. The Primary Owner is exempt from that reconciliation and keeps membership and role even when absent from the directory. Single sign-on (SSO) enforcement governs how people sign in, and it carries no such exemption. SSO enforcement is applied by email domain, so a Primary Owner whose email address is on an enforced domain must authenticate through SSO. Because Hassan's address uses the consultancy's enforced domain, he signs in to Claude through SSO like his colleagues on that domain.